**Claude Opus 5 with `thinking={"type": "disabled"}`: any effort restriction? And what comes back?**

Yes, there is a restriction. Claude Opus 5 accepts `"disabled"` only at `high` effort or lower, and the same limit applies to Claude Haiku 5.5. Keep effort within that range when you send this value on the Messages API.

With `"disabled"`, Claude doesn't think at any point in the turn, and the response contains only text and tool calls. The value works only on models that accept it. Claude Sonnet 5.5 uses `"between_tools"` instead, and Claude Sonnet 5.6 can't turn thinking off. Expect lower quality on tasks with several steps in exchange for the time and tokens that you save.